Mixing skill sources in a single session is supported in the Claude Managed Agents beta: an agent can have an attached skill such as Anthropic's pre-built `xlsx` and also use skills found in GitHub repositories mounted on the session. Matching names don't cause one skill to replace another, whether the overlap is with an attached skill or between two repositories. Both stay available with separate paths. The two sources involved are the agent's `skills` array (C#, Go: `Skills`) and each repository's root `.claude/skills` directory.